ai-message-builder is a skill in the Enginy plugin for Claude. Its marketplace description says it writes a personalized email for each prospect, drawing on that person's company and role. The skill uses AI Messages, the feature that generates full emails at send time. It also previews an example with missing data and includes an unsubscribe option.